**Two accumulator classes show up in my IDE's autocomplete for the Anthropic Java SDK, `MessageAccumulator` and `BetaMessageAccumulator`. Which do I pick?**

Look at the client call that opens your stream. An accumulator collects stream events and builds the final message from them, with its content, tool calls, stop reason and usage. The Anthropic Java SDK has one for each of its two Messages clients:

| Stream opened through | Accumulator |
|---|---|
| `client.messages()` | `MessageAccumulator` |
| `client.beta().messages()` | `BetaMessageAccumulator` |

A service that streams through the regular client in one place and the beta client in another will use both classes, each next to its matching call.